When a picture is already online, say at `https://example.com/image.png`, a TypeScript developer can give the Claude API the address itself. The user message lists the image block first and the instruction after it as a text block. What makes the block a by-address reference is its `source` object, which sets `type` to `"url"` and puts the address in the `url` field.

```typescript
messages: [
  {
    role: "user",
    content: [
      { type: "image", source: { type: "url", url: "https://example.com/image.png" } },
      { type: "text", text: "Describe this image" },
    ],
  },
],
```

This array is the `messages` parameter of `client.messages.create`.